The `thinking` setting in a Claude API request can expose a summary of how Claude arrived at a ticket classification. Set its `type` to `"adaptive"` and its `display` to `"summarized"`:

```text
thinking: {"type": "adaptive", "display": "summarized"}
```

The summary is then read from the `thinking` blocks of the response. A given response may lack such a block, since Claude can skip thinking when the ticket is simple.